**Q: After I approve a plan in Claude Code, I want enough time for NVDA to tell me the new permission mode. Is there a knob for that?**

Use the `CLAUDE_AX_ANNOUNCEMENT_HOLD_MS` environment variable. It sets how many milliseconds the screen stops updating after you approve a plan, which gives your screen reader room to announce the new permission mode.

Two conditions apply. You need Claude Code v2.1.288 or later, and the hold is part of screen reader mode, the opt-in mode that prints plain, labeled lines. You turn that mode on with `claude --ax-screen-reader`, with `CLAUDE_AX_SCREEN_READER` set to `1`, or with `"axScreenReader": true` in your user settings file.